Claude Code v2.1.293 and v2.1.328 are two version thresholds that matter to users of Microsoft Foundry, Amazon Bedrock, and Google Cloud (Google managed). The lower one, v2.1.293, is the earliest release that supports auto mode with Haiku 5.5 on those providers. The higher one, v2.1.328, is the earliest for auto mode with Sonnet 4.6 or Opus 4.6. A developer on Bedrock with v2.1.300 therefore meets the auto mode requirement for Haiku 5.5 but must update for Opus 4.6.